**Two ordinary charges: the arithmetic of fallback on Claude Platform**

Fallback means sending a request that one Claude model refused to a different model. Claude Platform attaches no fee to the refusal or to the fallback. Each attempt is priced as a normal request at the rates of the model that handled it, which gives a simple sum:

total = refusal charge (zero if the refusal is unbilled) + retry charge

The second term never drops out. A retry is a separate charge on the fallback model, so it is owed even when the first term is zero.

Anthropic illustrates the sum with Claude Opus 5.5 declining a request of 20,000 uncached input tokens before producing any output, after which Claude Opus 4.8 answers in 1,000 tokens. The example assumes that both models count the input as the same number of tokens. All prices are in USD.

The first term uses the Claude Opus 5.5 input price of $4 per million tokens. A billed refusal costs 20,000 × $4 / 1,000,000 = $0.08, and an unbilled one costs $0.

The second term uses Claude Opus 4.8 prices. Input at $5 per million comes to $0.10, and output at $25 per million comes to $0.025, so the retry costs $0.125.

Adding the terms gives $0.125 when the refusal is unbilled and $0.205 when it is billed. The same 20,000 tokens cost $0.08 on one model and $0.10 on the other, because each attempt follows the price list of its own model.

When the fallback is done with server-side fallback, a single response reports each attempt.